`ant profile list` shows the profiles of the `ant` CLI for Claude Platform and marks the active one with an asterisk. Run it before `ant auth login --profile admin --admin` and note the result, because that sign-in makes `admin` the active profile, and your other shells use it too. Until you switch back, clients in those shells that rely on the active profile, such as the `ant` CLI, can run as an admin. When the admin work is complete, undo what the sign-in commands changed, the active profile included.